All outgoing traffic at a tram operator passes through a forward proxy, and the company's Claude Enterprise organization has an IP allowlist. An engineer connecting the depot-maintenance MCP server to claude.ai needs to know how both affect the order of work.

For an MCP tunnel on Docker Compose, the forward proxy is set up first, ahead of the install. That step is skipped if it was already done for this install, or when following "add a host", which copies the first host's files.

Images need attention too. If the engineer built images for the forward proxy on one release and now verifies a different one, those images must be built again on the release being verified.

The IP allowlist needs the egress address of the deployment or of its forward proxy. An Owner adds that address, so the engineer passes it along before installing.